**Q: Java SDK, `claude-opus-5-6`, tiny `maxTokens` because I only want "A", "B" or "C". Some responses have no answer text at all. Bug?**

Look at `stop_reason`. If it's `max_tokens`, the limit cut the response short. Thinking is on by default on `claude-opus-5-6`, and thinking tokens count toward the limit, so the response might end with no `text` block. Raise the value and send the Messages API request again.

Size the limit for thinking plus the answer: for a one-letter reply from a model that thinks, something like `1024` is appropriate, not `1`. The API field is `max_tokens`. It's spelled `maxTokens` in the Java and PHP SDKs and `MaxTokens` in the C# and Go SDKs.